After hand-typing her ninth nested schema for a warehouse assistant, Mei finds that she forgot a required field in two of them. All her arguments are plain text values such as order numbers, and the boilerplate is nearly identical each time.

The Claude Cookbook's Cost Optimization guide handles this for Claude API tool definitions with a small Python helper. It takes a dict of parameter names and descriptions and builds the `input_schema`, the part of a tool definition that describes its arguments:

```python
def _tool(name, description, params):
    return {
        "name": name,
        "description": description,
        "input_schema": {
            "type": "object",
            "properties": {k: {"type": "string", "description": v} for k, v in params.items()},
            "required": list(params),
        },
    }

_tool("get_order", "Retrieve an order.", {"order_id": "Order ID"})
```

Every parameter becomes a described string, and every parameter is listed in `required`. A tool with optional or non-string arguments needs a schema that this helper does not produce.